**Can Claude close out GitHub security alerts for me through Claude Desktop's built-in GitHub connector, or is that beyond it?**

It can act on them, depending on the connector's configuration. For third-party (3P) deployments, Claude Desktop v19.28495.1 (2026-12-15) gave Claude the ability to dismiss, resolve, reopen, or assign security alerts through the built-in GitHub connector.

The condition is the connector's `toolsets` setting: it must include `all`, `code_security`, `dependabot`, or `secret_protection`. By default, Claude asks you first, so an alert isn't dismissed or reassigned without a question unless that default has been changed.